**Q: What cleanup steps does Claude for Manufacturing apply to IDs before matching them across systems, and does the order matter?**

The plugin's `data-consolidate` skill uses what it calls a normalization ladder, five transformations ("rungs") applied in this order:

1. Trim leading and trailing whitespace, because manual exports carry trailing spaces constantly.
2. Normalize case, folding to a single case for comparison only.
3. Normalize punctuation.
4. Restore lost leading zeros.
5. Strip the revision suffix.

Order does matter. Each rung is more aggressive than the one before it, so the skill's join-keys reference says that stopping early is safer than going further than needed.